**A Claude Academy course for life scientists new to AI**

Bench, computational and clinical scientists working in the life sciences can learn to use Claude without any prior AI experience. Claude Academy offers them a structured program made of short lessons, 2 to 7 minutes apiece, most of which are exercises carried out directly in Claude. The total is 3 hours across 40 lessons, and finishing does not earn a completion badge. The course, which is in beta, is titled "AI Fluency for Scientists (beta)."